**Hard links in folders connected to Cowork**

Hard links can't be created in a folder connected to a Cowork session. As a result, these commands fail there:

```
ln            # without -s
cp -l
git clone --local
```

Copy the file where you would have linked it, and run `git clone` without the `--local` option when you need a clone of a repository in that folder.